**Surely both namespaces get the same TLS secret for the egress gateway's CA? Setting up self-hosted Claude Managed Agents on Kubernetes.**

They share a name, `cma-egress-ca`, but not the contents. The `cma` namespace gets a TLS secret with the certificate authority's certificate and key, while `cma-server` gets a configmap holding only `ca.crt`. What both namespaces do share is the random value in `cma-egress-gateway-key`:

```bash
kubectl -n cma create secret tls cma-egress-ca --cert=egress-ca.crt --key=egress-ca.key
kubectl -n cma-server create configmap cma-egress-ca --from-file=ca.crt=egress-ca.crt
GATEWAY_KEY=$(openssl rand -hex 32)
printf %s "$GATEWAY_KEY" | kubectl -n cma create secret generic cma-egress-gateway-key --from-file=gateway-key=/dev/stdin
printf %s "$GATEWAY_KEY" | kubectl -n cma-server create secret generic cma-egress-gateway-key --from-file=gateway-key=/dev/stdin
unset GATEWAY_KEY
```

Delete the local `egress-ca.key` afterward, because it lets its holder impersonate any website to your sandboxes.